`/deal-pipeline-review` is one of the five slash commands (commands whose names begin with a slash) in the ActiveCampaign plugin for Claude. It reviews deal pipeline structure. According to the plugin's listing in the Claude marketplace, it also surfaces deals by stage, top deals by value and likely stuck deals.